Yusuf supports a school's IT department and is writing the code that turns Claude's keyboard requests into real keystrokes. He needs to know how a shortcut such as saving a file is spelled, and whether capital letters matter.

The `key` action of the computer toolset in the Claude beta Messages API puts the key or key-combination in its `text` field. A "+" combines modifiers with a key, as in "ctrl+s", "alt+Tab" or "ctrl+shift+Escape":

```json
{"text": "ctrl+shift+Escape"}
```

Key names are case-insensitive, so "Tab" and "tab" name the same key. Common names like "Return", "Tab", "Escape", "Up", "Down", "Left", "Right", "Home", "End", "Page_Up", "Page_Down", "Delete" and "BackSpace" are supported. Yusuf's parser splits on "+", compares names without regard to case, and keeps the underscore in "Page_Up" and "Page_Down".